**Prototype works in the cloud sandbox with an uploaded CSV, a GitHub repo and a memory store. Flipping to self-hosted is a one-word change, right?**

The environment's `type` is one word, but the session's resources need a second look. In Claude Managed Agents, resources are the things you attach to a session: files, GitHub repositories and memory stores. An environment with `config: {type: "self_hosted"}` runs tools in a container that you control, and there the mounting of `file` and `github_repository` resources works differently from a `cloud` environment. Memory stores behave differently as well. Your prototype uses all three kinds, so check and retest how each reaches the agent on the self-hosted sandbox before you switch. The `networking` block also stops applying.